Tracking an EU regulation or directive once it reaches final form means watching what is published in the Official Journal. For that job, Anthropic's regulatory-legal plugin (in the claude-for-legal repository) points to EUR-Lex, `https://eur-lex.europa.eu/`, in the Regulatory Source Catalog used by its reg-feed-watcher skill. Access is either through RSS based on a search or through the EUR-Lex webservice, for which a key is required; the key costs nothing.